The policy of re-running failures at higher effort was computed by Anthropic task by task from Claude Opus 5.5 runs on a SWE-bench Pro subset, a coding benchmark scored by tests. Effort is the Claude API setting for how much the model thinks and checks its work. Starting at `low`, where 13% of tasks failed, and re-running those at `high` solved about 97% for about $0.17 USD per task. Starting at `medium` also solved about 97%, for about $0.24. Running everything at `high` solved 95.3% for $0.29. The re-run costs count the failed cheap attempts.